Henrik administers a fleet of Macs with Claude Code installed through the native installer. In process listings he sees background sessions running from `~/.local/share/claude/ClaudeCode.app`, and he wants them launched from the installed binary itself.

`CLAUDE_CODE_DISABLE_BG_STABLE_PATH`, set to `1`, makes each background session's host process run from the installed binary. It concerns macOS with the native installer and requires Claude Code v2.1.295 or later.

The shell is the wrong place for it. It belongs in the `env` block of user settings, a managed settings file or an MDM policy:

```json
{
  "env": {
    "CLAUDE_CODE_DISABLE_BG_STABLE_PATH": "1"
  }
}
```

Henrik should warn his users first: macOS may ask again for permissions such as folder access, and it may do so after each update.